`ErrSessionMemoryNoToken` is the Go SDK's form of a failure that Claude Managed Agents self-hosted workers log as `the work item carried no sessions token`. It fails the work item and means the per-session `secret` never arrived at the worker. There are two causes: memory on self-hosted environments isn't enabled for your organization, or the script that spawns the sandbox didn't pass the secret along. Forward `ANTHROPIC_WORK_SECRET` into the sandbox. If an in-process worker, which polls and runs work in one process, still logs the message, contact support.